**Code Review: Parsing a Claude Classification Response in Python**

The submission below handles the response of a Claude API call made with the Anthropic Python SDK. The prompt asks Claude to put a ticket summary in `<summary>` tags and a category label in `<intent>` tags.

```python
text = message.content[0].text
intent = re.search(r"<intent>(.*?)</intent>", text).group(1)
```

**Comment 1: refusals go unhandled.** When Claude declines, `message.stop_reason` equals `"refusal"` and there is no complete text to work from. A deployed classifier should raise an error first.

**Comment 2: the block is chosen by position.** Select it by type instead, taking the first `text` block and defaulting to `""`.

**Comment 3: a missing tag crashes the function.** Calling `.group(1)` on a failed search throws. Test the match and fall back to an empty string.

**Comment 4: the pattern and result need tidying.** Pass `re.DOTALL` so the pattern can span line breaks, and call `.strip()` on the captured group. The summary also needs extracting with the matching `<summary>` pattern.

The revised code:

```python
if message.stop_reason == "refusal":
    raise RuntimeError("Claude declined to classify this ticket.")
summary_and_intent = next(
    (block.text for block in message.content if block.type == "text"), ""
)

summary_match = re.search(
    r"<summary>(.*?)</summary>", summary_and_intent, re.DOTALL
)
summary = summary_match.group(1).strip() if summary_match else ""

intent_match = re.search(r"<intent>(.*?)</intent>", summary_and_intent, re.DOTALL)
intent = intent_match.group(1).strip() if intent_match else ""
```

After these changes, a declined ticket produces a clear error, and a reply with an absent tag yields an empty value.